# Design note: a multi-organization Security posture dashboard

**Goal.** Show security control results for the linked organizations under one parent, using the Compliance API endpoint `GET /v1/compliance/organizations/{organization_id}/security_posture` with a key for the parent organization. Each call reads a single organization.

**Which organizations produce data.** Some tiles may get a 404. That happens for an organization that is not on Claude Enterprise, one without Security posture (a Claude Console organization, for example), one whose Security posture page is turned off, and one that the endpoint does not serve. It also happens for the parent organization's own ID, an organization under another parent, and a deleted, unknown, or non-UUID ID. A single-organization key would add a 404 for anything it does not cover. A failed availability check returns 404 too and can clear later, so the next scheduled run tries again.

**Pacing.** The collector can exhaust either the shared Compliance API rate limit or the lower limit on this endpoint. On 429 `rate_limit_error` it pauses for `retry-after` and logs `error.message`, which says which limit applied.

**Grouping.** Rows are grouped by `section`, the response's only grouping field. They will not mirror the Security posture page, which groups by product and does not derive its groups from sections alone.

**Expected discrepancies.** A caption warns that passed and total figures can run below the page's, because the page counts controls that the response omits. Requests and page loads each evaluate everything anew, so a changed or unreadable setting can affect only one of them.

**Attester names.** Where `attested_by` is filled, it identifies the person only through `user_id`. The dashboard resolves that through List organization users, which gives names and email addresses for current members. The ID also matches the `actor`'s `user_id` on the attestation activity.